**Files API (`file_id`) under preserved thinking**

The Files API lets a Claude API request refer to content by `file_id`. On preserved-thinking models such as Claude Fable 5.2, where `thinking` blocks must match the conversation that produced them, its use is for content whose bytes would otherwise drift between turns, such as a re-fetched URL or a re-encoded upload. A `file_id` does not reduce the tokens an image costs, so it cannot serve as an image cap.